Drivers disputing a fee at a parking-garage chain open a chat, and each chat starts a little slower than it should. The developer also finds a growing pile of identical assistant configurations that nothing refers to. The Python handler explains both:

```python
def handle_chat():
    agent = client.beta.agents.create(...)      # runs on every invocation
    session = client.beta.sessions.create(agent=agent.id)
```

In Managed Agents, in beta on Claude Platform, putting `agents.create()` at the top of the hot path has two direct costs. Orphaned agents accumulate, since each invocation leaves one behind. Every invocation also pays the create latency for nothing, because the agent is a persisted configuration that is meant to be reused.

The fix separates setup from runtime. Create the agent once, in a setup script or with `ant apply`, and store its ID. The handler then loads that ID and calls only `sessions.create()`.